# Worked example: a licensed local MCP server that shows forms

An administrator of Claude Desktop on 3P deploys a local (`stdio`) modeling server to Windows and macOS devices through `managedMcpServers`. Each running copy uses up a license, and its `run_scenario` tool asks the user a question with a form.

**Paths.** The Windows values of `command` and `args` go in the entry, as `envHelper` would, and the macOS values go under `platformOverrides`. An override replaces the whole value, so `args` is written out completely. The Macs are updated first, because versions from before `platformOverrides` use the entry's own values everywhere. All files named by `command`, `envHelper`, and `args`, plus any script in `envHelperArgs`, are installed where only administrators can change them.

**Forms.** In Claude Desktop 20.12914.0 or later, a local managed server can show a form while Claude calls one of its tools. The first such call after the app starts still fails, and Claude is told to repeat it. From then on, every task, chat, and Code session that uses the server starts its own process. If a second process quits as it starts, the app continues with the first one and forms still fail.

**Decision.** Extra processes would consume licenses, so the form-showing tool is set to `blocked` in `toolPolicy`:

```json
{
  "name": "modeler",
  "transport": "stdio",
  "command": "C:\\Program Files\\Corp\\modeler.exe",
  "args": ["--config", "C:\\Program Files\\Corp\\modeler.json"],
  "platformOverrides": {
    "darwin": {
      "command": "/opt/corp/bin/modeler",
      "args": ["--config", "/opt/corp/modeler.json"]
    }
  },
  "toolPolicy": { "run_scenario": "blocked" }
}
```